**Q: Approving sites one by one in Claude Science is getting tedious. Is there a blanket option, and what's the catch?**

Ask Claude to "allow any website". This opens HTTPS sites to the chat's sandboxed code on a machine you connected, without your having to name each one.

The risk is significant. With any website allowed, code can send any file it is able to read to any site, and it can also reach some of your organization's internal sites. If the machine's admin limits sites, or Claude Science uses your organization's proxy, ask for permitted sites individually instead. Note too that in **Auto** mode, or after you chose **Always allow** for an earlier site, Claude can allow sites without asking you to confirm.